`skills.get` is an IAM permission on Claude Models on Google Cloud (Anthropic managed) that authorizes four read routes: `GET /v1/skills/{skill_id}`, `GET /v1/skills/{skill_id}/versions`, `GET /v1/skills/{skill_id}/versions/{version}` and `GET /v1/skills/{skill_id}/versions/{version}/content`. Its companion, `skills.list`, authorizes `GET /v1/skills`. The predefined roles Admin (`roles/claude.admin`), User (`roles/claude.user`) and Viewer (`roles/claude.viewer`) each include both permissions.